**Can I keep hard-coding one token when I create sessions?**

*My Managed Agents prototype uses a single GitHub token at session creation and it runs fine. We open it up to customers soon, and I planned to leave that part alone.*

That approach holds up only for a one-tenant setup. Once you have end users, it falls apart, because each of them needs their own GitHub credential and those credentials must be kept isolated from each other. Managed Agents solves this with vaults. A vault is a per-user container of credentials that you register once and then reference by ID on each session you create for that user. Create one vault per customer, attach that customer's credential to it, and stop hard-coding the shared token.